A consulting firm's monthly usage email needs only file uploads and new chats since April 1. The developer's script downloads every Claude event and discards most of them locally.

The Activity Feed of the Compliance API can filter on the server. It accepts `organization_ids[]`, `actor_ids[]`, and `activity_types[]`, repeatable array-bracket parameters passed once per value. A time window uses `created_at.gte`, `created_at.gt`, `created_at.lte`, and `created_at.lt`.

```bash
curl --fail-with-body -sS -G \
  "https://api.anthropic.com/v1/compliance/activities" \
  --data-urlencode "activity_types[]=claude_file_uploaded" \
  --data-urlencode "activity_types[]=claude_chat_created" \
  --data-urlencode "created_at.gte=2026-04-01T00:00:00Z" \
  -H "x-api-key: $ANTHROPIC_COMPLIANCE_ACCESS_KEY" \
  -H "anthropic-version: 2026-10-21"
```

Here `activity_types[]` appears twice because two types are wanted. The feed produces hundreds of distinct activity types, so naming the two relevant ones removes the local filtering step.